**We're connecting a second MCP server with workload authorization grants. Will it need a new issuer URL?**

No. In Claude Managed Agents (where these grants are in beta, by request), all of your organization's `wag` credentials share one issuer. It appears as `issuer` in the `auth` object returned when you create a credential, for example `https://identity.anthropic.com/issuers/iss_abcdefghijklmnopqrstuv`. That URL identifies your organization in every grant, and it doesn't open in a browser.

You still register it for the second server. Give the full issuer URL to that MCP server's authorization server and grant your agents access there. The place to do so differs between servers, so look in the server's documentation or admin settings for how to accept workload authorization grants.